**Our Claude Code traffic goes through an LLM gateway with `CLAUDE_CODE_SKIP_VERTEX_AUTH` set. I got "Google Cloud credentials expired or invalid," so I should rerun the gcloud login, correct?**

Not in that setup. The credential to refresh is the gateway token, which lives in `ANTHROPIC_AUTH_TOKEN` or `ANTHROPIC_CUSTOM_HEADERS`. Update the token in whichever variable you use, then retry the request.

The `gcloud auth application-default login` command is the fix for people who authenticate with application default credentials. Claude Code shows the same leading phrase in both cases, because the request for Google Cloud's Agent Platform came back with a 401. If the hint says credentials are managed by this environment, leave the token alone and either retry or contact your administrator.